**payroll-prep: names with no hire record**

The payroll-prep skill in Anthropic's Small Business plugin tells Claude not to include a timesheet name that has no hire record, even when the hours look normal. Claude asks the owner whether this is a new person or a name to match to someone else:

```
"D. Amara" appears on the sheet with 22 hours. No hire record.
New apprentice, or a name I should be matching to someone?
```

The skill warns that paying first and sorting it out later creates a tax and classification problem.